Entity definitions, metric calculations and common query patterns are the three kinds of context that a company-specific data analysis skill advertises when it is built from the template of Anthropic's data-context-extractor skill (data plugin, anthropics/knowledge-work-plugins). The description ties that context to the company's `[WAREHOUSE_TYPE]` and says when to use the skill: for three primary use cases, `[PRIMARY_USE_CASE_1]` through `[PRIMARY_USE_CASE_3]`, or for any data question needing company-specific context. Next to the description in the frontmatter sits the skill's name:

```markdown
name: [company]-data-analyst
```